Getting Claude into an OAuth-protected Model Context Protocol (MCP) server takes two steps. First, complete the OAuth flow, whose details are in the MCP specification's Authorization section at https://modelcontextprotocol.io/specification/2025-11-25/basic/authorization. Second, pass the resulting access token to the Messages API's beta MCP connector inside that server's own entry:

```json
"mcp_servers": [
  {
    "type": "url",
    "url": "https://example-server.modelcontextprotocol.io/sse",
    "name": "authenticated-server",
    "authorization_token": "YOUR_ACCESS_TOKEN_HERE"
  }
]
```

Keeping the token refreshed is your job. The field that carries it is `authorization_token`.